**I'm an app developer with no access to our control plane. What should I check with the platform team before trying Claude Workload Identity Federation on Kubernetes?**

Ask them whether the `--service-account-issuer` flag is configured on the Kubernetes API server, and what its value is. Workload Identity Federation (WIF) for the Claude API requires that flag. Most distributions set it by default, and kubeadm clusters typically use `https://kubernetes.default.svc.cluster.local`.

On Anthropic's side, you need permission in the Claude Console to create service accounts, federation issuers and federation rules for your Anthropic organization.

Anthropic also needs a way to validate token signatures. Either the issuer's JWKS endpoint is reachable from the public internet over HTTPS on port 443, or you fetch the JWKS from inside the cluster and register it in `inline` mode.